The gaps list in the Claude for Manufacturing plugin, which tracks setup items that are still outstanding, carries rate names and never rate values. An entry identifies the rate and its status without the number, as in the plugin's example: *"burden rate — not confirmed, quote-build is running on a placeholder."* Here `quote-build` is the plugin's quoting skill, and a placeholder is a rate the plant recorded at onboarding as its own best guess, with a stated assumption.